**Worked example: preparing a Zoom meeting app for testing**

Suppose a developer with a Zoom admin account is building a web app on the Meeting SDK and follows the testing guide from the Zoom plugin for Claude, which lives in the partner-built folder of Anthropic's knowledge-work-plugins repository.

She begins in Zoom Marketplace. Because the guide says to always keep development and production in separate apps, she registers "MyApp - Development" for testing and debugging and "MyApp - Production" for live users. Each app has its own Client ID and Secret.

Next she needs two test participants. Her admin account lets her create them by API: two POST requests to `https://api.zoom.us/v2/users`, each with an `Authorization: Bearer` access token and a body of `action: 'create'` plus a `user_info` object holding `email`, `type`, `first_name` and `last_name`. She sets `type` to 1 for Basic users. For the addresses she takes the guide's tip and uses `testuser+1@company.com` and `testuser+2@company.com`, plus-sign aliases that deliver to one inbox.

Her webhook server runs on port 3000 and must be exposed to the internet. The guide recommends ngrok but lists two alternatives, and she picks localtunnel:

```bash
npm install -g localtunnel
lt --port 3000
```

Cloudflare Tunnel was the other option, installed with `brew install cloudflare/cloudflare/cloudflared` and started with `cloudflared tunnel --url` followed by the local server's base URL.

Finally she enables debug logs in the Meeting SDK Web client:

```javascript
const client = ZoomMtgEmbedded.createClient();

client.init({
  debug: true,
  zoomAppRoot: document.getElementById('meetingSDKElement'),
  language: 'en-US',
});
```